# Self-test: predict the outcome of these inline tool requests

Every case uses the Claude Messages API through the Python SDK with `claude-opus-5-6`. Defining a tool inside a message is a beta feature.

**Case 1.** A call to `client.beta.messages.create` passes `betas=["inline-tools-2026-09-15"]` and appends this message after a user turn:

```python
{"role": "system", "content": [{
    "type": "tool_addition",
    "tool": {"type": "tool_definition", "definition": {
        "name": "db_query",
        "description": "Run a read-only SQL query against the analytics database.",
        "input_schema": {
            "type": "object",
            "properties": {"sql": {"type": "string"}},
            "required": ["sql"],
        },
    }},
}]}
```

*Answer:* Starting at that position, `claude-opus-5-6` can emit a `tool_use` block for `db_query`, exactly as for a tool declared in `tools`.

**Case 2.** The same request also withdraws a declared tool by reference but omits `mid-conversation-tool-changes-2026-07-01`.

*Answer:* No second header is needed. `inline-tools-2026-09-15` covers by-reference additions and removals too.

**Case 3.** Several turns later, a `db_query` definition arrives with an extra property in `input_schema`.

*Answer:* It takes the place of the earlier definition from there onward.

**Case 4.** An Anthropic-defined server tool is already available, and a custom tool is defined under its name.

*Answer:* The request gets a 400 error, and `error.details.error_code` reads `tool_name_conflict`, because the types differ. A newer version of that same server tool would not be treated as a different type.

**Case 5.** After one message in the history, 10,001 tools defined since the first user message are available.

*Answer:* The result is a 400 error with `available_tools_limit_exceeded` as the `error.details.error_code`. Having more than 10,000 deferred tools (`defer_loading: true`) available after any message triggers the same code.